`cache_control` markers are outside what the Claude API's preserved-thinking prefix check considers. The prefix check verifies that the conversation preceding a replayed thinking block has not been edited. A client can add a `cache_control` marker, move one to a different block, or remove one, anywhere in the request, and the check gives the same result as before. Such changes are not a cause of invalidated thinking.